A developer has finished the Okta half of the setup for a fleet-maintenance report generator: the service app exists and receives tokens. Now she needs to tell Anthropic to trust those tokens, and she wonders where Okta gets connected.

This is the Anthropic half of Workload Identity Federation (WIF), which trades an Okta JWT for a short-lived Claude API access token. In the Claude Console, open the Workload identity page at `platform.claude.com/keys/workload-identity`, click **Connect workload**, and select **Custom OIDC**.

The wizard walks through three tasks and creates the resources for her: it registers the issuer (her Okta custom authorization server URL), creates a service account, and creates a federation rule that matches on the Okta token. If she prefers not to use the wizard, she can send the same values to the Admin API.